**Q: I assumed Claude could only read reports from Eulerian and that the tracking setup was out of reach. Is that how it works?**

A: That assumption is mistaken. The Eulerian Marketing Platform MCP, which connects Claude to a Eulerian Technologies account, has an area called Collect & Tracking Configuration, and its Claude marketplace listing says that Claude can "manage the full tracking setup." The listed items are campaigns, publishers, products, goals, funnels, profiles, sections, labels and custom parameters. SEM accounts, SEM campaigns and SEM creatives are included as well, along with websites and tracking hostnames. Reporting is a separate area of the same integration, named Analytics & Reporting.